**I signed in with Google from Claude Desktop and got "Claude didn’t get the access it needs". I assumed logging in was enough. Does IT have to give me more permissions?**

Start with your own sign-in before you go to IT. In Claude Desktop on 3P with Claude Models on Google Cloud (Anthropic managed), the message `Claude didn’t get the access it needs` is a prompt to check whether the user ticked the checkbox on Google's permission page. If you went past that page without selecting the box, sign in from Claude Desktop again, and make sure that the checkbox is selected this time. An administrator helping a user with this error should ask about that checkbox.